Compare a status update from an earlier Claude model with one from Claude's latest models. The newer one tends to stick to facts about progress instead of celebrating itself, and its phrasing sounds slightly more fluent and colloquial, less like a machine. Not every model follows the communication defaults: Claude Opus 5 can run long, Claude Fable 5.1 tends to write few progress updates in long tool-calling turns, and Claude Fable 5.2 sometimes does too. The general pattern is the more direct, more conversational communication style of the latest models.